**Cost, tokens, latency: where are those described in a hillclimb `state.json`, and can I give them a unit?**

They are described in the optional `perf_fields` array, which lists the runtime fields the report surfaces. Each entry is a `PerfField` with the shape `{ id: string, label?: string, unit?: string }`, so a unit and a friendlier label are both available:

```json
{ "id": "latency_s", "label": "Latency", "unit": "s" }
```

In the `hillclimb/v2` schema you can also omit `perf_fields` completely. The renderer then falls back to its default set of six fields: `cost_usd`, `in_tokens`, `out_tokens`, `web_searches`, `tool_calls` and `latency_s`.